**Reusing an old workspace for a new customer**

An idle workspace left over from a former customer must not be handed to the next one. Safety data generated there keeps flowing to the first customer's bucket and key, whoever is sending the traffic, and no edit can swap or clear the customer. The same ban on reuse covers the user profile. This is the rule for workspaces linked to a customer under Enterprise Frontier Safeguards (EFS) on Claude Platform.